**Q: We're planning to connect an AI agent to a lot of internal systems. What groundwork did Cyera do before it launched Claude Cowork?**

Cyera ran data-mapping exercises before rollout, according to Anthropic's case study. They covered three questions: which systems Claude would connect to, which of those contained production data, and how Cyera would maintain observability. The team also worked through each connection with the people responsible for it. Joe Tustin, Cyera's Principal Technologist for Applied AI, said, "We had to do a lot of work with the system and business owners for each system we connected to in order to understand what people wanted to use it for, what type of data they needed, and how Claude could access it." He called that work "a huge unlock."